**A certificate or token is unknown** is the first outcome that an Owner tests for when checking a Claude Enterprise MCP tunnel. The label needs two findings at once: no cluster or host uses the item, and no Owner recognizes it. A token that some host uses doesn't qualify, and neither does a certificate that an Owner can identify, since each meets only part of the definition at most.